# Code review: a Claude API key committed to a repository

**The change under review** adds this Python settings file to a Git repository, and the branch has already been pushed where people outside the team can read it:

```python
# settings.py
API_KEY = "<the team's real Claude API key, pasted here>"
```

**Comment 1: take the key out of the repository.** Anthropic advises against keeping a Claude API key in version control, meaning a system such as Git that tracks changes to source files. This line puts the key there, so the change can't be approved as written.

**Comment 2: treat this key as possibly compromised.** Outsiders could have read the branch, which gives us reason to suspect the key. Editing the file doesn't revoke anything, so revoke the key in the Claude Console. After logging in, open platform.claude.com/settings/keys, click the three horizontal dots next to this key, and choose "Delete API key."

**Comment 3: generate a new key.** The "Create key" button on that same API keys page produces a replacement.

**Comment 4: store the replacement properly.** A freshly generated Claude API key should be saved somewhere secure. A secrets management system, which is a tool built to hold credentials, is the example that Anthropic gives. Please save the new key there, and don't paste it into `settings.py`, because that would put the replacement into version control just like the original.

**Verdict:** changes requested. Resubmit once the old key is deleted and no key value appears in the diff.